Two jobs overwrote each other's scratch files last night. A font foundry runs its glyph-checking agent's commands on one build machine, all in the same folder, and that machine can also reach any address on the internet.

The foundry is using a self-hosted sandbox in Claude Managed Agents (beta), meaning that its own worker program executes the agent's bash and file tool calls. Both problems are the foundry's to fix. The operator of the worker hosts isolates sessions from each other and controls network egress, the outbound traffic from those hosts. Network reach in a self-hosted sandbox follows your own network policy.

A cloud environment divides the work differently. Anthropic gives every session its own fresh Linux container, and you set network rules on the environment. If the tools don't have to run on the foundry's infrastructure, that default option removes the hosts to operate.